**Reference card: what each Managed Agents event asks of a Ruby client**

This card applies to Claude Managed Agents sessions consumed through the Ruby SDK (beta namespace). A `case event.type` block inside `stream.each` sorts events by the response they need.

| Event | Client response |
|---|---|
| `agent.message` | Print the text of each block with `event.content.each`. |
| `agent.tool_use`, `agent.mcp_tool_use` | Show `event.name`, and answer the call if it is marked `ask`. |
| `agent.custom_tool_use` | Read `evaluated_permission` before any other step. |
| `session.error` | Print it and continue streaming. |
| `session.status_idle` | Continue on `requires_action`, and otherwise leave. |
| `session.status_terminated` | Always leave the loop. |
| Anything else | Ignore it in the `else` branch. |

**Display.** Progress output needs two expressions:

```ruby
event.content.each { |block| print block.text }   # agent.message
puts "\n[Using tool: #{event.name}]"              # tool-use events
```

**Errors and termination.** An error does not justify a `break`, because the session's work can stay open after it. Termination does, with no further check. Read the error text so that a nil `error` or message cannot disturb the loop:

```ruby
puts "\n[Error: #{event.error&.message || "unknown"}]"
```

**Custom tools.** The client's own code executes these. Under `ask`, the confirmation must precede the execution. Under `deny`, the tool stays unrun and the call receives no answer.

**Events from the past.** Listed history can also demand a response. When a client reconnects, it searches the past events for a tool call marked `ask` that lacks both a confirmation and a result, and it answers that call the same way as a live pause. While it tails afterwards, a `requires_action` idle keeps the stream open, and every call is answered at its own event.